**I've created a vault with a credential for my MCP server. Do I now update the agent to point at it? (Claude Managed Agents, Ruby SDK.)**

The vault is attached to the session, so the agent stays as it is. Pass the vault's ID in `vault_ids` when you create the session:

```ruby
session = client.beta.sessions.create(
  agent: {type: "agent", id: agent.id, version: agent.version},
  environment_id: environment.id,
  async_tools: {type: "enabled"},
  vault_ids: [vault.id]
)
```

A vault holds credentials for MCP server URLs, and the ones you attach should cover the URLs that the agent declares in `mcp_servers`. Because `vault_ids` is an array, one session can receive several vaults. The `agent:` value shown is the typed hash form, which names both the agent's ID and its version; a plain `agent.id` is also accepted.